# Four Misreadings of "Linked" in Anthropic's Verification Portal

An AWS account, Google Cloud project, or Azure subscription becomes a linked cloud account once your organization proves to Anthropic that it administers it. The status is easy to misread.

**"Linked means approved."** It does not. Each Anthropic program needs its own approval, whatever accounts are linked. The reverse also matters: a program that your organization is already approved for can start to apply as soon as an account is linked. Link only the accounts that should have those programs.

**"Linked and approved means switched on."** Some programs add a per-account step. The Cyber Verification Program has access levels that an approved organization enables separately for each linked AWS account or Google Cloud project. The control is **Access on linked accounts** on the program's page in the portal. You might be asked for billing details first, and the change can take some time to reach the account. Organizations that use Enterprise Frontier Safeguards (EFS) should read the guidance for using the program with EFS beforehand, because some platforms need different steps.

**"Linked means the program works on any platform."** A link has no power to bring a program to a platform that doesn't offer it. For the Cyber Verification Program, the Claude Help Center lists the platforms that do.

**"Linked is a toggle that I control."** Unlinking an account is something only Anthropic can do, and so is moving it to a different organization. An account also belongs to just one organization at a time, so two organizations can't both hold a link to it at once.